A research technician moving into her first independent project is told to write down the decisions it rests on, and she isn't sure what belongs on the list. The Parameter Fixation Strategy, a reference file of the scientific-problem-selection skill in Anthropic's Bio-Research plugin, calls these decisions parameters, meaning the choices that define a project. It lists eight common ones. System is the organism, cell type, tissue or molecule, and question is the biological phenomenon to study. Tool or method is the experimental approach, while application is the practical use or goal. Output is the form that the results will take. Collaborators are the people she will work with, timeline is how fast she must move, and resources are what is available or necessary.